Halfway through refactoring a billing module late on a Friday, a freelance developer named Oksana hits her token limit. She has another AI provider and a different code editor available, but starting there from nothing would cost her the thread of an afternoon's work.

Meko, a plugin in the Claude marketplace, is meant for moments like this. It lets users resume their context over time or switch between LLMs (large language models) and IDEs (integrated development environments), picking up where they left off. Meko's listing names three cases where this helps: running out of tokens, an LLM going down for a while, and wanting to use a different AI provider. Oksana's trouble is the first case, and moving to her other provider is the third. With her context kept in Meko, she could continue from it in the other tool.